**Must I migrate my existing eval results to the hillclimb layout?**

*We already have a results directory from an earlier eval of our Claude app. I was told hill-climbing requires moving everything into `.claude/hillclimb/`. True?*

No, keep what you have. The `.claude/hillclimb/<flow-name>/` layout is the default for starting fresh, and an existing results directory and file layout from a prior eval should stay in use for the `/claude-api hillclimb` loop. The condition is about content. Each run has to produce this data per case:

- the full transcript
- `model`
- `usage`
- the grade dict

All four must come from the same model call, so check that your runner satisfies this before the loop begins.